**Once I write a response to a review case in our EFS bucket, could Anthropic edit or remove it?**

It can't. In an Enterprise Frontier Safeguards (EFS) S3 bucket, the review IAM role lets Anthropic read and list your responses, but not write, change or delete them. The role also cannot read a transcript. What it does allow is writing, reading and listing review cases, and writing summaries and notices.

Deletion is confined to one kind of session. Anthropic labels each session's job with a source identity, and only a session labeled `anthropic-efs-review-removal` can delete. That session's only S3 actions are listing versions of review cases, summaries and notices and permanently deleting them.